A binder designed against a bare, truncated crystal construct may aim at a surface that glycans cover, or that is missing altogether, on the cell. Guarding against this takes three steps: reading the target's UniProt entry for N-glycosylation sequons, glycosites, disulfides, natural variants and isoform boundaries close to the footprint; predicting leads again with the full extracellular region or full domain architecture; and checking the direction of approach with respect to the membrane and other domains. These native-context checks make up A9 in binder-gauntlet, Anthropic's skill for validating designed protein binders.